Titan MCP, the integration behind the Titan Email plugin, gives Claude several abilities in a Titan business email account, according to its Claude marketplace listing. Claude can search and read mail, reply and send on the user's behalf, check availability and book meetings, manage a to-do list, and organize the inbox with labels. The listing attaches a condition: availability depends on the user's Titan plan, and plans vary by provider.